**How tres-import-contacts picks a sheet and drops empty rows**

For an XLSX workbook with several sheets, the tres-import-contacts skill in the TRES Finance plugin for Claude Code looks for one named "Contacts", matched case-insensitively, and uses the first sheet if no such name exists. While reading data, it skips any row in which every cell is `None` or an empty string. The reason given is that openpyxl, the Python library used to read the workbook, sometimes returns extra `None` rows at the bottom of a sheet.